While writing a small HTTP wrapper by hand, a backend engineer named Tomasz has the URL for reading a Claude conversation worked out, but he isn't sure which headers his wrapper should be able to send.

He is calling Get chat messages in the Claude Compliance API, `GET /v1/compliance/apps/chats/{claude_chat_id}/messages`, which returns one chat's message history and file metadata. The endpoint lists two headers, both strings. `anthropic-version` is not marked optional, so his wrapper should always include it. `x-api-key` is marked optional.

```
GET /v1/compliance/apps/chats/claude_chat_abc123/messages
anthropic-version: <version>
x-api-key: <key>
```

In his wrapper, Tomasz makes the version a required setting and lets the key be an optional one that is added to the request when present.